The Shared chats modal in Claude, opened from Settings > Privacy, lists each previously shared chat with three details: its title, the date it was shared, and its link. This lets the user review and access earlier shared content. If the user has no shared chat snapshots, the modal displays the message "No shared content found."